**One async pattern for MCP tools, resources and prompts**

Defining one asynchronous pattern for tools, another for resources and a third for prompts would have meant a separate task implementation per request type in the Model Context Protocol. The experimental tasks design avoided that and gave applications a consistent experience: whatever kind of request a task augments, the same two methods manage it, `tasks/get` and `tasks/result`. This design decision is recorded in SEP-1686 (Tasks), dated 2025-10-20, which describes tasks as shipped in the `2025-11-25` specification and defers to the current specification for authoritative requirements.